# Troubleshooting: a Claude Code hook's setMode entry has no effect

**Symptom.** A `PermissionRequest` hook, which Claude Code runs before a tool permission prompt, approves a call and returns an entry like this in `updatedPermissions`, yet the permission mode stays the same:

```json
{ "type": "setMode", "mode": "bypassPermissions", "destination": "session" }
```

**Check the mode name.** A `setMode` entry takes `mode` and `destination`. The valid modes are `default`, `auto`, `acceptEdits`, `dontAsk`, `bypassPermissions`, `plan`, and `manual`, which is an alias for `default`.

**Check where the session runs.** In Claude Desktop v5.1231.0 or later, Claude Code ignores a hook's `setMode` entry in local sessions and in SSH sessions to macOS or Linux. Once the hook has approved, select one of the permission modes that Desktop lists.

**Check how the session was launched.** A switch to `bypassPermissions` works only if bypass mode was available from launch, through one of these:

- `--dangerously-skip-permissions`
- `--permission-mode bypassPermissions`
- `--allow-dangerously-skip-permissions`
- `permissions.defaultMode: "bypassPermissions"` in user, `--settings` or managed settings

Without one of them, the update is a no-op.

**Check for a block.** The bypass update also does nothing when `permissions.disableBypassPermissionsMode` disables the mode, or when the session starts in restricted mode.

**Check what you expected to be saved.** Every entry sets `destination`, which decides whether the change reaches a settings file. With `session`, no file is written. `localSettings` targets `.claude/settings.local.json`, `projectSettings` targets `.claude/settings.json`, and `userSettings` targets `~/.claude/settings.json`. One exception overrides all four values: Claude Code never persists `bypassPermissions` as `defaultMode`.